**Ruby, Claude Managed Agents. MCP server entry on an agent: which keys?**

Three of them: `type: "url"`, a `name` and a `url`. Each server is one hash in the `mcp_servers:` array that you pass to `client.beta.agents.create`, in the SDK's beta namespace. The entry for the GitHub MCP server looks like this:

```ruby
mcp_servers: [
  {
    type: "url",
    name: "github",
    url: "https://api.githubcopilot.com/mcp/"
  }
]
```

The `name` is the label that the agent's `mcp_toolset` tool entry refers back to through `mcp_server_name`. Leave authentication out of this hash. Credentials for the server are stored in a vault, and a session attaches that vault when it is created, using `vault_ids:`.